**The tools array and the messages travel in the same Claude API request, so surely they get identical HIPAA treatment with strict tools?**

They travel together, but they are not handled the same way afterward. With strict tool use (`strict: true` on a tool definition), the API compiles each `input_schema` into a grammar and caches that compiled schema separately from message content, for up to 24 hours since last use. Those cached schemas do not receive the same protections for protected health information (PHI) as prompts and responses do. That gap is the reason PHI must stay out of tool schema definitions even though strict tool use is HIPAA eligible. Prompts and responses are where HIPAA safeguards protect PHI.